A coding bootcamp instructor has students build a trivia night host that checks each answer with a lookup tool and reasons about what it finds. The end-of-unit quiz has a true-or-false item: "Reasoning between lookups is eligible for zero data retention, with no conditions attached."

The item concerns interleaved thinking, the Claude Platform feature that lets a model such as Claude Sonnet 5.6 think after a tool returns and before its next call or answer. The first half of the statement is right, because interleaved thinking is eligible for zero data retention (ZDR). The second half makes it false, because restrictions apply to Covered Models.

An accurate answer key states both parts: interleaved thinking is ZDR eligible, and Covered Models are subject to restrictions. Students should check whether the model they picked is a Covered Model before repeating the claim for their own project.